A recording made to test whether an application edits its history is useless if the assistant turns contain no reasoning, since the Claude API's preserved-thinking check verifies only replayed thinking blocks. Two approaches fill such a purpose-made capture with thinking. One is to give the conversations tasks that need reasoning. The other is to raise effort during capture, leaving all other request content identical to production. The parameter for that is `output_config.effort`, set to `"max"` on Claude Fable 5.2.